**Script that deletes a Claude API telemetry destination via the SDK keeps failing. I'm signed in as an admin. Why?**

Look at your environment first. On the Claude API, the SDK and the CLI send `ANTHROPIC_API_KEY` whenever it is set, in place of your sign-in or token. The request then isn't authenticated with the credentials that you meant to use. This affects adding, changing and deleting an OpenTelemetry destination, which is the record of the OTLP endpoint that the API sends spans to.

Leave the variable unset in the shell or process that runs the script:

```bash
unset ANTHROPIC_API_KEY
```

Then run the request again. In a Claude Console organization, adding and changing destinations takes the admin role, while the developer role can view them.